A product analyst has been asked whether upgrading to newer models actually improves what users see, or only moves benchmark scores. He goes looking for a number from a live product.

Notability tracks user reports of problem content in Notability Learn, its Claude-powered study layer, through thumbs up/down buttons. Since Learn's early releases, those reports have fallen from 33 per 10,000 questions to roughly 18, a drop of about 45%. Anthropic's customer story credits the cut to Notability upgrading to newer Claude models.

Matt Todd, Senior Engineer at Notability, treats the rate as a central measure: "This is a good keystone indicator that user experience is improving with each new model." For the analyst, the useful form is the ratio, reports per 10,000 questions, compared between Learn's early releases and the later figure.